Fatima, a data analyst, tried to write her first Claude Code shortcut with every option at once, and now she cannot tell which part is broken. She wants a sensible order of work for a second attempt.

The command-development skill in Anthropic's plugin-dev plugin offers seven tips for writing simple slash commands. Start basic, with a single responsibility and a clear purpose. Add complexity gradually, beginning without frontmatter, the optional YAML settings block. Test incrementally by verifying that each feature works. Use a descriptive name that indicates the command's purpose. Always document arguments with `argument-hint`. Provide examples by showing usage in comments. Handle errors by considering missing arguments or files.

Fatima restarts with a plain Markdown instruction for one job and tests it. She then adds an argument with a line such as `argument-hint: [target]`, tests again, and considers the case where the named file is missing.